`404`, when logged by the proxy of a Claude Enterprise MCP tunnel, can mean a wrong path in the connector URL. It belongs to the third point of failure, the proxy's routing to your MCP server. At that step `mcp-proxy` logs one of two things: `request completed` with your server's status, or a proxy error. The "Proxy errors" troubleshooting cases cover `421` and redirects. Research preview tunnels need release 3.0.0 or later for these instructions.